Yusuf, a solo developer, is about to set up permissions for an app that creates and lists Zoom users. He is tempted to guess one broad permission name and assume that it covers every call.

The Zoom Plugin's SCIM2 reference, in Anthropic's knowledge-work-plugins repository, gives different guidance. It notes that scope names, the named permissions that an API call requires, are defined per operation and frequently use granular names. Its instruction is: "Check the API Hub operation page for the exact scopes before implementation."

The reference's endpoint tables for the Zoom SCIM2 API give methods, paths, summaries and operation IDs, with no scope column. So Yusuf opens the Zoom API Hub page for each operation he plans to use, such as `userSCIM2List` and `userScim2Create`, and records the exact scopes before he writes the code.